**Q: I plan to sign out a few hundred Claude Enterprise members in a loop. Does sign-out have its own quota, separate from our other admin calls?**

There is no separate limit. The beta endpoint `POST /v1/organizations/users/{user_id}/sign_out` falls under the rate limit that Admin API endpoints share, so your organization's other Admin API traffic draws on the same limit as your loop.

When the organization goes over that limit, the request returns 429. The `retry-after` response header tells you when to try again, so have the loop read it, wait, and then resend the request for that member.